**Which parts of a document block count as quotable evidence?**

*I'm loading research notes into the Claude API, and each has a body, a headline and a pile of tags. What goes where if I want citations?*

Anything that should be citable belongs in `source`, because citations draw only on text found there. The `title` and `context` fields are optional. Both are passed to the model, but neither is used toward cited content. Since `title` is limited in length, keep the headline there and put the tags in `context`, as ordinary text or stringified JSON:

```json
{
  "type": "document",
  "source": {
    "type": "text",
    "media_type": "text/plain",
    "data": "Soil samples from plot B showed higher moisture."
  },
  "title": "Plot B notes",
  "context": "{\"tags\": [\"soil\", \"moisture\"], \"season\": \"spring\"}",
  "citations": { "enabled": true }
}
```